Two skills and a documentation connector come bundled in one Claude marketplace plugin for voice agents. One skill looks back at calls an agent has already handled, and the other examines an agent's prompt before it goes live. Their names are call-review and prompt-review. The third piece, a docs-search connector, is for looking up how the platform is set up and what it offers. The plugin that ships all three is Synthflow, built for the Synthflow AI voice-agent platform.